Results from `GET /v1/compliance/organizations/{organization_id}/security_posture`, the Compliance API endpoint for an organization's Security posture, depend on more than the organization's own settings. Every call evaluates the security controls again, and a result can differ from the previous call with no setting changed. Two examples of causes are an end date that has come and a recommended value that Anthropic has changed. These are examples and not a complete list, so a changed result does not by itself show that someone edited the organization's configuration.